**Claude for Outlook model requirements**

Claude for Outlook, one of the Claude for M365 add-ins, supports fewer models than Claude for Excel, PowerPoint, and Word. On a third-party platform connection it needs a Claude Opus model at version 4.7 or later, or a Claude Sonnet model at version 5 or later. A newer model from another family doesn't satisfy the requirement. As a result, a gateway or cloud connection that works in the other three apps can fail in Outlook.